**Q: My workspace API key should be enough to read that workspace's rate limits through the Claude Rate Limits API, right?**

No. Keys scoped to a single workspace, including workspace keys, don't work with the Rate Limits API. Its endpoints belong to the Claude Admin API and require Admin API credentials. You have three options:

- A Console Admin API key.
- An access token with the `org:admin` scope.
- A personal or service account key scoped to the organization.

With the third option, the key carries the permissions of the user or service account it belongs to. Check the key's scope as well, because a personal or service account key qualifies only when it is scoped to the organization.